**Setting up the TypeScript MCP authorization example**

The TypeScript example of an OAuth-protected Model Context Protocol (MCP) server, for protocol version 2026-07-28, depends on three MCP TypeScript SDK packages, Express, the JWT library `jose`, and Zod 4. Install them along with two development dependencies:

```bash
npm install @modelcontextprotocol/server@^2.3.0 @modelcontextprotocol/express@^2.0.2 \
  @modelcontextprotocol/node express jose zod@4
npm install --save-dev tsx @types/express
```

Next, set `"type": "module"` in `package.json` and put the server code in `server.ts`. Start it with `tsx`:

```bash
npx tsx server.ts
```